**When is it worth locking down manual Claude Tag edits?**

*New admin here. Our scripts configure Claude Tag through its API, and I keep finding settings that don't match what we pushed, because teammates tweak them. Is there a feature for this?*

Yes, Claude Tag read-only mode fits that case. It is an organization setting that makes claude.ai and Slack refuse most manual changes to Claude Tag. Two situations call for it. One is yours: edits by people are undoing values your pipeline set. The other is a process decision, where you want changes to Claude's settings routed through the pipeline, meaning the scripts or Terraform configuration that call the Claude Tag API. That API is a beta for Claude Enterprise organizations only.